One note per call is Rule 1 of clinical-note-extract, Anthropic's skill for structured extraction from clinical notes, and each extraction worker sees exactly one note in a clean context. The reason is what the skill's `failure-modes.md` reports about concatenating notes into a single prompt: later notes lose recall sharply compared with being handled alone, and nothing flags the loss, since the findings are missing without any error. The catalog lists this first and names it batched-document recall collapse.